Preserved-thinking migration work on a Claude harness looks for code that edits already-sent history, because such edits invalidate earlier thinking. One kind of edit is exempt from being "fixed": the deliberate removal of a secret, personal data that must be deleted, or injected text. Do not restore that text to win the thinking back. Routine redaction of sent turns is a different matter, and a harness that does it should redact before the first send.